# Checking spend in Claude Code without a gateway spend limit

A developer who reaches Claude through a Claude apps gateway and has no spend limit can still see how much has been spent today, this week and this month. Those three amounts appear in Claude Code's `/usage` command. They were added on November 6, 2026, in Claude Code 2.1.319, on the condition that the gateway itself is on that version or a newer one.